**Giving a Claude Managed Agents agent custom tools adds a runtime job**

An agent can be configured with custom tools as well as the prebuilt toolset (`agent_toolset_20260401`) and MCP servers. Choosing custom tools creates work for the code that runs sessions in Claude Managed Agents: although Anthropic hosts the agent loop, the client is responsible for dealing with every custom tool call that the agent makes, not just the first. Those calls show up under the event name `agent.custom_tool_use`, so that is the type to match on.